**What does a nonprofit get for hosting a Claude Corps fellow?**

Anthropic's list of what Claude Corps host organizations receive includes these five items:

- Fully funded fellows
- A $10,000 implementation grant
- Claude licenses and API credits
- Dedicated Anthropic office hours
- Two in-person convenings

The fellows are early-career people trained in AI who work full-time and in person at the host nonprofit for 12 months on real projects. The $10,000 implementation grant is listed as its own item, alongside the fully funded fellows. Anthropic funds and manages Claude Corps in partnership with CodePath, which is the fellows' employer of record.